A backup tool for an engineering firm parses error text to work out which download failed. It requests a file by an ID starting with `claude_file_`, but the error names an identifier that appears nowhere in its queue:

```text
File not found: 0d3b8f72-6c1e-4a59-b2de-7f4c9a1e5b60
```

This is the normal 404 `not_found_error` body in Anthropic's Compliance API for a `claude_file_...` ID. Both the file endpoints and the generated-file endpoints return it, and it identifies the file by its underlying UUID rather than by the ID sent in the request. The cause is that the file ID does not exist in an organization the key can read, or the file has been deleted.

The tool should record the requested ID alongside each call and use that to mark the failure, matching on status code and `error.type` instead of message text.